Webhook-triggered is the name for a self-hosted Claude Managed Agents (beta) worker that starts polling only after an event arrives. Its handler wakes on `session.status_run_started` and then begins to poll the queue for work. The benefit is that no poller sits idle. The cost is a webhook endpoint that Anthropic can reach. Among the ready-made workers, the Python, TypeScript and Go SDK workers support the pattern, and the `ant` CLI worker does not.